The `bedrock-mantle` endpoint of Claude in Amazon Bedrock supports the Messages API at `/anthropic/v1/messages`, but five other Claude Platform API endpoints are absent from it. Those five are Message Batches, Models, Admin, Compliance, and Usage and Cost. An integration that calls any of these APIs can't make those calls through `bedrock-mantle`, even though its Messages API requests work there.